An inside sales rep forwards a customer's message to the estimating desk: "Can you do $3.80? And we'd need the first article two weeks earlier." It reads like one request about price.

The `quote-build` skill in Anthropic's Claude for Manufacturing plugin treats it as two. The skill warns that customers frequently bundle a scope change into what sounds like a price negotiation. Here the earlier first article is the scope change.

The skill tells Claude to separate the two, price the scope change as a scope change, and show it as its own line in the revision. The estimator then decides whether it is a concession or a new requirement. The reason, according to the skill, is that a scope change absorbed silently into a price negotiation is how margin disappears without anyone being able to point at where.